An online bookshop runs a Claude Managed Agents agent with a custom tool that looks up catalog entries, and those entries contain links to publishers' pages. Tomás, who maintains the agent, wants to check whether the agent's web_fetch tool may follow links that come back from that lookup.

He can read the answer with the Anthropic Terraform provider (`anthropics/anthropic`, in public beta):

```hcl
data "anthropic_beta_agent" "shop" {
  agent_id = var.agent_id
}
```

Under `tools.agent_toolset_20260401.configs`, the read-only block `web_fetch.url_sources.client_tool_results` reports which custom tools' results contribute URLs that web_fetch may fetch. Tomás should not read a null value as a ban. The block is null when it has not been set, and that state allows every custom tool's results to contribute URLs, his catalog lookup included. When it is set, its nested attributes `all`, `except`, `none` and `only` describe the choice.